**Q: What's this Owner access setting Anthropic announced for Claude Enterprise?**

Owner access is a setting for custom roles that Anthropic announced on October 20, 2026, as a beta on Claude Enterprise. When it is turned on, the custom role carries an Owner's full admin permissions, and the role still governs which models, connectors, and features its members can use. A person in that role can therefore administer the organization the way an Owner would while staying inside the role's other limits. One boundary applies: the setting doesn't cover what only the Primary Owner can do.